**Keeping Auto mode working with the Claude API**

Auto mode, in which a safety check reviews Claude's actions, needs two preparations from an administrator of Claude Desktop on 3P with the Claude API (`inferenceProvider` set to `anthropic`). Both belong before February 16, 2027, when Claude Code's built-in safety check ends. First, confirm that the provider reviews actions, model by model, for everything that users can select. Second, bring every device to Claude Desktop 19.9903.1 or later.